**The `interactive_message_actions` event**

`interactive_message_actions` is the Zoom webhook event for a button click in the Team Chat chatbot example of the Zoom plugin (anthropics/knowledge-work-plugins). Its payload supplies `actionItem`, `toJid`, `accountId` and `userName`. The handler, `handleButtonClick`, switches on `actionItem.value` to pick a reply and sends an "Unknown action" message when no case matches.

```javascript
const { actionItem, toJid, accountId, userName } = payload;

switch (actionItem.value) {
  case 'option_a':
    await sendTextMessage(toJid, accountId, '✅ You selected Option A');
    break;
  // 'option_b' and 'cancel' cases
  default:
    await sendTextMessage(toJid, accountId, `Unknown action: ${actionItem.value}`);
}
```